Claude Enterprise applies customer-managed encryption keys (CMEK) at the organization level. CMEK means that a key kept in your own key management service wraps the data keys with which Anthropic encrypts stored data. On this product the key protects the whole organization, and an organization is limited to one key. Claude Platform has a different scope: there, a key protects a workspace and may be used by more than one.